# Design Note: Answering Tool Calls in a Bedrock Managed Agents Session

**Scope.** Our client supplies two kinds of replies to a Managed Agents session on Amazon Bedrock and reads them back through the beta List Events endpoint.

**Approvals.** A `user.tool_confirmation` event approves or denies a pending tool execution. It answers an `agent.tool_use`, `agent.mcp_tool_use` or `agent.custom_tool_use` event whose `evaluated_permission` is `ask`, and that event's id goes in `tool_use_id`. The `result` is `allow` or `deny`, and `deny_message` can add context to a denial. A listed denial looks like this:

```json
{
  "type": "user.tool_confirmation",
  "id": "sevt_01abcdefghijkmnopqrstuvw",
  "result": "deny",
  "deny_message": "Use the staging database instead.",
  "tool_use_id": "sevt_01ABCDEFGHJKLMNPQRSTUVWX",
  "sent_by": null,
  "session_thread_id": "sthr_0123456789ABCDEFGHJKLMNP"
}
```

**Custom tool output.** After executing a custom tool, the client reports the result as `user.custom_tool_result`. Here the link field is `custom_tool_use_id`, holding the id of the `agent.custom_tool_use` event. The optional `content` accepts text, image, document or search result blocks, and the optional boolean `is_error` marks a failed execution.

**Where ids come from.** We take them from the tool use events themselves. The `stop_reason.event_ids` field of a `session.status_idle` event may list the same ids, but that event can arrive much later or not at all, so nothing in the client waits on it.

**Thread attribution.** On both reply types the server fills in `session_thread_id`, an id starting with `sthr_`, when it routes the event to a subagent thread. A missing field means the primary thread received it.